**Q: I pay for Claude Max and connected my personal Outlook.com mailbox. Which Anthropic agreement governs that? I guessed a paid plan meant some business contract.**

The consumer agreements govern it. On Free, Pro, Max, and Ultra plans, connecting a personal Microsoft account through Claude's Microsoft 365 connector falls under Anthropic's Consumer Terms of Service and Privacy Policy. Paying for Max doesn't change that, since the same two documents cover the connection on all four of those plans. They are the ones to read if you want to know the terms for your Outlook.com connection. Team and Enterprise plans don't show the personal account option in the first place.